**Q: What does a basic message request look like in Anthropic's Python SDK, and what is max_tokens for?**

You call `client.messages.create` with a model, a `max_tokens` value and a list of messages. The Claude Cookbook notebook on sampling past max tokens, published May 8, 2024, uses this pattern:

```python
import anthropic

client = anthropic.Anthropic()
MODEL_NAME = "claude-haiku-4-5"

message = client.messages.create(
    model=MODEL_NAME,
    max_tokens=4096,
    messages=[{"role": "user", "content": "..."}],
)
```

Replace `"..."` with your prompt. The `max_tokens` parameter limits how long that one response can be, here 4096 tokens. Be aware that `claude-haiku-4-5` is Claude Haiku 4.5, a legacy model. The notebook picks it because its continuation technique, ending a request with an assistant message, is accepted only on that model.